# How to receive MCP resource updates over HTTP without `resources/subscribe`

SEP-2575 ("Make MCP Stateless", created 2025-06-18) removes the `resources/subscribe` and `resources/unsubscribe` methods from the Model Context Protocol (MCP). They were inherently stateful, since the server had to remember which resources each client had subscribed to. These steps show the replacement as accepted. The proposal is Final and preserved as a historical record, so check the current MCP specification for authoritative requirements.

**Step 1: Declare the resources.** Build a `subscriptions/listen` request (type `SubscriptionsListenRequest`) and list the resource URIs in its `notifications` param:

```json
{
  "notifications": {
    "resourceSubscriptions": ["<resource uri 1>", "<resource uri 2>"]
  }
}
```

The request's `params` also hold `_meta` with `io.modelcontextprotocol/protocolVersion`, `io.modelcontextprotocol/clientInfo` and `io.modelcontextprotocol/clientCapabilities`.

**Step 2: Send it with `POST`.** The server answers with a stream of server-sent events (SSE) that stays open, marked `Content-Type: text/event-stream`.

**Step 3: Read the acknowledgment.** The first JSON-RPC message on the stream MUST be a `SubscriptionsAcknowledgedNotification`, whose method is `notifications/subscriptions/acknowledged`. It lists the notification subscriptions that the server has agreed to honor.

**Step 4: Handle updates.** For matching resources, the server sends `notifications/resources/updated` on this listen stream.

**Step 5: Add other subscriptions if needed.** One subscription is not the limit. A client MAY keep several active concurrently, for instance this one for resource updates and another with `toolsListChanged: true` for changes to the tools list. The JSON-RPC request ID of each `SubscriptionsListenRequest` identifies its subscription, so keep a record of the ID used for each one.